**Q: Got a 400 posting a `user` spend limit from our Claude Console org. Why?**

That pairing of organization type and scope isn't allowed. The Claude API's beta Set Spend Limit method, `POST /v1/organizations/spend_limits`, accepts only these combinations:

- A Claude Enterprise organization sets `user` limits, each of which applies to one member.
- A Claude Console organization sets `organization` and `workspace` limits.

Every other combination returns HTTP 400, including a `user` scope from a Console organization and a `workspace` or `organization` scope from an Enterprise one. For your Console organization, switch to an `organization` or `workspace` scope. Setting those two through the API is in an early access preview, so contact your Anthropic account team to request access.